**Q: I thought the description in a skill.md file was just a label for humans browsing the list, so I wrote "brand stuff." Does it matter?**

It matters a great deal. Claude uses the `description` field to determine when to invoke your skill, which makes it critical. The field is required, sits in the YAML frontmatter at the start of skill.md, and allows a maximum of 1,024 characters.

A clear description covers two things: what the skill does and when to use it. In place of "brand stuff," write something like this:

```yaml
description: Apply Acme Corp brand guidelines to presentations and documents, including official colors, fonts, and logo usage.
```

This version names the action, the kinds of files, and the elements the skill covers.